**A phone test shows no sign-up offer**

Trying your connector in Claude for Android or Claude for iOS yields no sign-up dialog box, and that reflects where you connected. A multi-connector plugin (connectors and tools packaged together) also skips it when added, but may show it during plugin setup. Before blaming either, verify that Anthropic enabled the feature for your listing at least 2 hours earlier; otherwise try again later. These limits apply to **Continue with Claude**, part of the beta for signing in with Claude.